A chemistry tutor named Devraj has noticed a pattern. When he asks Claude a quick question, the answer stays in the chat. When he asks for a full practice worksheet, it appears in a separate window beside the conversation. He wants to know what decides this.

The separate window holds an artifact, a piece of work Claude makes for you to edit, revisit, and share. Claude creates an artifact when the content meets these criteria:

- It is significant and self-contained, typically over 15 lines.
- You are likely to edit it, iterate on it, or reuse it outside the conversation.
- It stands on its own without extra context from the conversation.
- You are likely to refer back to it or use it later.

Devraj's worksheet is long, makes sense to a student who never saw the chat, and will be reused each term, so it meets all four.